The Atlassian Teamwork Graph CLI plugin for Claude Code is powered by Atlassian's context graph. According to the plugin's Claude marketplace listing, it maps people, content, activities and relationships across a user's tools, and it does so in a permission-aware way. The listing says that this mapping lets an agent query and act across the whole organization from the terminal.